The Anthropic account team handles requests for access to self-hosted Claude Managed Agents, so contacting that team is the step for anyone who doesn't have access yet. People who belong to a Claude Console organization that has already been granted access take a different route: they sign in to the Claude Console at https://platform.claude.com and switch to that organization.